The code execution tool in Claude for M365, the Claude add-ins for Excel, PowerPoint, Word, and Outlook, is recorded in two parts when telemetry goes to a custom OpenTelemetry collector. The code that Claude runs becomes the tool's input, and whatever that code prints becomes the tool's output. Each part is kept only up to the attribute size cap. If the code fetches an address, the address can show up in the input or in the output, and the fetch can also have a tool span of its own.